# Worked example: opening Code sessions to one package host and a Gerrit review host

An administrator delivers configuration for Claude Desktop on third-party (3P) through the Enterprise Admin Console. The developers review changes in Gerrit on a `googlesource.com` host and also use GitHub and GitLab.

**Starting state.** The egress allowlist `allowedEgressHosts` is unset. With configuration from the console, as with a bootstrap server or a managed source such as an MDM profile, the unset key turns on Claude Code's sandbox. Where it runs, sandboxed shell commands reach no host, and **Local sandbox** and **Strict sandbox mode** under **Settings > Code** are on and locked.

**The change.** The administrator lists two hosts, replacing `<name>` with the project's own name:

```json
"allowedEgressHosts": ["packages.example.com", "<name>-review.googlesource.com"]
```

**Results:**

- Claude Code's Web Fetch tool and shell sandbox receive the list as managed settings, unless separately deployed Claude Code managed settings take precedence.
- Sandboxed shell commands reach these two hosts only. Developers on Windows, or on Linux without Claude Code's sandbox dependencies, run commands unsandboxed and can reach any host that the network allows.
- Claude Desktop, which reads pull request, GitLab merge request, and Gerrit change status itself, can read the Gerrit change. It does so without a sign-in, and only because the review host is allowed.
- GitHub and GitLab status reads need no entry. The list doesn't limit them, and they use each developer's own `gh` and `glab` sign-ins.

**Reversal.** Setting `disableNonessentialServices` to `true` stops the GitLab and Gerrit reads.